An online furniture shop generates product descriptions with Claude, and Ingrid, the developer in charge, finds them too generic. Her fix so far has been to add more sentences to one long block of instructions, where guidelines and product data run together.

The Claude Academy course "Building with the Claude API" devotes a section to writing better prompts, titled "Prompt engineering techniques". It has five lessons:

- Prompt engineering
- Being clear and direct
- Being specific
- Structure with XML tags
- Providing examples

These match Ingrid's trouble closely. The lessons on clarity and on being specific relate to her vague wording, the lesson on XML tags is about giving a prompt structure, and the last lesson is about including examples. She can open the course at academy.claude.com, take the five lessons in order, and check herself with the quiz on prompt engineering techniques that follows them.